A procurement lead comparing AI vendors for a very large workforce wants to know what decided the matter for a company of similar size, and whether that company committed to a single vendor.

At Advantage Solutions, a retail solutions provider with 60,000 frontline teammates, the choice was made with Tenex, an AI transformation firm. Anthropic's case study says Advantage chose Claude as one of the platforms to build around, so it is not described as the only one. Tenex Managing Partner Arman Hezarkhani gave the reasoning: "With their scale and reach, Advantage needed a platform with enterprise-grade power and reliability. Claude was one of the leading models we could stand up quickly at their scale." In his account, the criteria were power, reliability and speed of deployment at Advantage's size.